A fraud review that once took 30 minutes came down to 90 seconds, which is 20 times faster. That result appears in an Anthropic customer case study about a small North American financial services company whose AI agents automate fraud detection, document verification, and risk analysis. The company is Inscribe, and the case study credits its use of Claude for the 20x cut in review time.